The `read:compliance_user_data` scope on an existing Compliance Access Key gave access to Claude in Chrome session transcripts starting September 18, 2026. The transcripts are returned by the Compliance API's local session endpoints, where these sessions have the `product_surface` value `claude_in_chrome`. The addition was released in beta and applied to Claude Enterprise organizations.